# Four ways `/pre-meeting` routes custodian and portfolio reads

In Anthropic's Claude for Financial Advisors plugin, the `/pre-meeting` skill divides custodian data into a shared group, which a portfolio platform can also report (balances, holdings, gains and flows), and a custodian-only group (accounts, scheduled transfers and alerts). The system that supplies the shared group is called the book of record. With a custodian connected, four cases are possible.

| Situation | Custodian read | Portfolio platform read |
| :--- | :--- | :--- |
| No portfolio platform connected | Both groups | None |
| Portfolio system only runs reports | Both groups; no book-of-record question is asked | Its reports still run for what a custodian doesn't report |
| Advisor names the portfolio platform | Custodian-only group alone | Unchanged |
| Advisor names the custodian | A second custodian read carries the shared group | Narrowed |

The narrowed read in the last row covers performance vs. benchmark, allocation vs. target and drift, and income and fees. It asks for no balances, holdings or household total, not even to reconcile against, and it has no alts (alternative investment) fields. Where the portfolio platform doubles as an alts platform, its alts are fetched by a separate held-away alts read. That platform's drift already counts them, so their line says "not in AUM above" in place of "not in AUM/drift above".

The last two rows depend on the advisor's choice, and the skill tells Claude to explain what each option gives while recommending neither. One limit matters to that choice: a custodian's figures cover only the accounts it holds, so a household with accounts elsewhere gets partial totals from it. While the question is open, the custodian-only read waits too, and it is sent in the same parallel pull as the shared group's read.